The owner of a small veterinary practice heard that Claude can click through screens and type into forms. He has no programmer on staff, and he spent an evening looking for a switch that would turn this ability on for his appointment software.

What he heard about is computer use, a beta feature in which Claude interprets screen content, moves a cursor, clicks and inputs text. He did not find a switch because access currently has two requirements. First, computer use is available only to Anthropic's commercial customers who use the Anthropic API. Second, a developer must build it and enable it.

To get it for the practice, he would need to be a commercial customer using the Anthropic API and have a developer set up and turn on the integration.